**Q: I'm an Owner on our Claude Team plan, which I thought was full access. Shouldn't I be able to request an export of our data?**

Owner is not quite full access. On Claude Team and Enterprise plans, two actions are reserved for the Primary Owner alone: requesting data exports and requesting Primary Ownership transfers. Owners, Admins and Users cannot do either. Since each organization has only one Primary Owner, your export request has to go through that single account. The same applies if your organization wants the Primary Owner role moved to someone else: the current Primary Owner is the one who can request the transfer, and an Owner cannot request it.